A graduate student who promotes a campus lecture series would like to try generating posters from templates with Claude, but he does not want to enter payment details just to experiment.

The Orshot connector can be tried without them. Orshot is an API for automated image, PDF and video generation from templates, and its listing says an Orshot account comes with 100 free credits every month, no credit card needed.

Setup has three steps, and Orshot says getting started takes a minute:

1. Connect the Orshot connector to Claude.
2. Authorize with an Orshot account.
3. Ask Claude to list the account's templates or render a first image.

The student completes the first two steps and then chooses either opening request. He might ask Claude to render a first image for the next lecture.